A language-tutoring company tells a partner school to raise its spending limit after calls start failing with 429 `enforced_spend_limit_reached`. The school does so, and nothing changes. The developer then tries paying for the calls from the company's own account, which fails as well.

The company charges schools through linked billing, Claude Platform's beta for billing Claude API requests to a customer's Claude organization. This 429 concerns the tutoring company itself: its organization has hit the monthly spend cap of its usage tier. The spend cap that the school set for the app plays no part, which is why the school can't fix anything.

Sending the request again doesn't help, even as one that the company pays for. Two options remain: request a higher monthly spend cap for the company's organization, or wait for the next month to begin (UTC).